**Managed Agents: GA yet? Which header, which platforms?**

Claude Managed Agents is not generally available; its status is beta. The beta header for it is:

```
managed-agents-2026-04-01
```

Three platforms offer Managed Agents, and the feature is in beta on every one of them:

- the Claude API
- Claude Platform on AWS
- Claude Models on Google Cloud (Anthropic managed)

So whether you reach Claude directly through the Claude API or through the listed AWS or Google Cloud offering, treat Managed Agents as a beta feature. When you copy the header value, keep the date portion exactly as written, `2026-04-01`.